An online marketplace has a haggling bot on Claude Opus 4.8. The backend slips pricing rules into the shopper's turn as tagged text, inside a `<system-reminder>` block. Then a shopper types the same tags and writes a rule of their own.

Text inside user or tool content can be forged by anything that writes to user-visible input. The Claude API's prompt-injection-safe replacement is the mid-conversation system message, a `role: "system"` entry appended to `messages[]`. It is the non-spoofable operator channel, the route for the application's own instructions.

```json
"messages": [
  ...history,
  {"role": "user", "content": "Can you go lower?"},
  {"role": "system", "content": "Discounts on this listing are closed."}
]
```

Switching loses nothing in prompt caching, since both patterns have the same caching profile. Claude Opus 4.8 supports these messages without a beta header, subject to platform availability. They are not available on Claude Sonnet 5.